**Two event names end in "delta". Which has the token count, which has the words?**

In a Claude Messages API stream, `message_delta` holds updates about the message as a whole: `stop_reason` (why the response ended) and usage. `content_block_delta` holds incremental content, one token or chunk at a time, such as a `text_delta`. A hand-written parser should print from `content_block_delta` and read the stop reason and token usage from `message_delta`. The raw Server-Sent Events show the split:

```
event: content_block_delta
data: {"type":"content_block_delta","index":0,"delta":{"type":"text_delta","text":"Hello"}}

event: message_delta
data: {"type":"message_delta","delta":{"stop_reason":"end_turn"},"usage":{"output_tokens":12}}
```

In the second event, `stop_reason` sits inside `delta`, while `usage` sits beside it.